**I attached a memory store as `read_only` in my self-hosted Claude Managed Agents sandbox. That makes the files immutable, correct?**

Not quite. In self-hosted Claude Managed Agents (beta), `read_only` access guards a memory store against upload. It does not guard the worker's local copy against modification.

The setting gives you three blocks:

- The worker's `write` and `edit` tools won't write under the store's directory.
- Nothing from that directory is uploaded by the worker.
- The memory store endpoints turn down writes to the store that use the session's `secret`, the per-session credential on the work item (`Secret` in C# and Go).

Files on the sandbox's disk can still be altered by other routes, such as commands run through the `bash` tool.